**Preparing documents at indexing time for precise citations**

A good citation points to a link that keeps working, shows a label the reader understands, and quotes only the relevant passage. On the Claude API, each citation repeats the source and title that the application supplied, so those qualities are set before the request is sent. Choose clear, permanent URLs, write descriptive titles, and break long documents into logical pieces; a document sent as one piece comes back in full with every citation. These choices map to the `source`, `title` and `content` fields of a `search_result` block.